**Treating Slack and Google Drive differently in one role**

A Claude Enterprise admin who wants a group to use Google Drive but not Slack doesn't need one rule for everything. A custom role can carry a single rule across all connectors, a different rule for each connector, or a rule for an individual tool within a connector. At each level the options are Blocked, Always allow, and Always ask, the last of which is the newer name for Needs approval.